**Event deltas and HIPAA: eligible or not?**

*Short one. The `event_delta` previews in Claude Managed Agents only live on the open stream, so I'd guess they count as HIPAA eligible even if stored sessions don't. Correct guess?*

No, event deltas are not eligible for HIPAA. Claude Managed Agents as a whole is not eligible, and that status applies to all of its sub-features. You're right that `event_start` and `event_delta`, the events that preview the agent's text while the model is generating it, are never persisted and exist only on the live stream. That behavior doesn't give the feature a separate status, though. Event deltas are a beta sub-feature of Managed Agents, so the same ineligibility covers them, whether or not a stream connection opts in to previews.